**Q: Install steps for Anthropic's HR plugin?**

Two commands install the human-resources plugin from the anthropics/knowledge-work-plugins repository. The first adds the repository as a plugin marketplace, and the second installs the plugin from it:

```bash
claude plugin marketplace add anthropics/knowledge-work-plugins
claude plugin install human-resources@knowledge-work-plugins
```

Run them in that order. In the second command, the part before the `@` is the plugin's name, `human-resources`, and the part after it is `knowledge-work-plugins`. The plugin is a people operations tool designed primarily for Cowork, Anthropic's agentic desktop application, and it works in Claude Code as well.